**Creating a Zoom meeting with one request**

To schedule a Zoom meeting programmatically, a client builds a small JSON body. In the quick start of the Zoom plugin's Meeting Automation guide (the plugin is partner-built for Claude), that body names a `topic`, sets `type` to 2, gives `start_time` in UTC and states a `duration`:

```json
{
  "topic": "Automated Meeting",
  "type": 2,
  "start_time": "2024-01-15T10:00:00Z",
  "duration": 60
}
```

The access token travels in an `Authorization: Bearer {accessToken}` header, alongside `Content-Type: application/json`. The request goes out as a `POST` to `https://api.zoom.us/v2/users/me/meetings`.